**Connection step of the developer portal**

Connection is the first step of the Claude Connectors Directory developer portal at claude.ai/directory/manage. The author connects the MCP server by pasting its `https://` URL or by choosing a custom connector already added to Claude. If users connect to different URLs, the author selects **Users connect to different URLs** and chooses **Multiple URLs** or **URL pattern**. A listing that uses either option can be published only once it has the **Verified** label.